The lowest starting price among current Claude models is $0.10 input and $0.50 output per million tokens; both are "from" figures. The same model offers 1M tokens of context, a 128K synchronous output limit, a June 2026 knowledge cutoff and `medium` default effort. Its thinking is listed simply as "Adaptive", whereas Claude Fable 5.2, Opus 5.6 and Sonnet 5.6 are "Adaptive (always on)". This model is Claude Haiku 5.5.